The `conditions` list in a hookify rule lets a single rule check several fields at once. Hookify, a plugin in Anthropic's claude-plugins-official repository, defines hooks as markdown files with YAML frontmatter, and `conditions` sits in that frontmatter. Each entry has three keys: `field`, `operator` and `pattern`. All conditions must match for the rule to trigger.

```markdown
---
name: warn-sensitive-files
enabled: true
event: file
action: warn
conditions:
  - field: file_path
    operator: regex_match
    pattern: \.env$|credentials|secrets
  - field: new_text
    operator: contains
    pattern: KEY
---
```